# Code review: `activate_skill` tool for an Agent Skills client

**Change under review.** The patch adds Agent Skills support through a dedicated activation tool named `activate_skill`, which takes a skill name and returns that skill's content. It declares `name` as free text and always registers the tool. On a machine with no skills, the system prompt gets the usage instructions followed by this catalog (the list of available skills):

```xml
<available_skills/>
```

**Comment 1: constrain `name`.** A free-text parameter leaves room for hallucinated names of skills that don't exist. Limit it to the set of valid skill names, for example with an enum in the tool schema.

**Comment 2: handle zero skills by omission.** When discovery finds nothing, drop the catalog and the behavioral instructions completely, and skip registering `activate_skill`. An empty `<available_skills/>` block, or a skill tool with no valid options, would confuse the model.

**Comment 3: match the instructions to the mechanism.** The draft instruction block tells the model to open `SKILL.md` with a file-read tool, which is the wording for file-read activation. This client activates through a tool, so the block beside the catalog should direct the model to call that tool with the skill's name:

```
The following skills provide specialized instructions for specific tasks.
When a task matches a skill's description, call the activate_skill tool
with the skill's name to load its full instructions.
```

**Verdict.** Changes requested on all three points.